**One of our staff clicked "Sign in with Google Cloud" in Claude Desktop and landed on a Google page saying "Access blocked". Is her account broken?**

Look at the OAuth client first. When Claude Desktop on 3P connects to Claude Models on Google Cloud (Anthropic managed) through in-app Google sign-in, the browser sign-in relies on an OAuth client. If Google answers with an "Access blocked" page, verify three things:

- The OAuth client ID configured for Claude Desktop is the correct one.
- The client's user type covers this particular user.
- Your Google administrator has allowed the OAuth client.

If you aren't the Google administrator yourself, ask that person to confirm the third item.